A school district's IT administrator keeps the Office Store switched off for staff. She assigned Claude's presentation add-in through the Microsoft 365 Admin Center, yet teachers report that nothing shows up in PowerPoint.

This can happen with Claude for PowerPoint, the add-in for Pro, Max, Team, and Enterprise plans. Organizations that have disabled "Let users access the Office Store" may find that admin-deployed add-ins don't appear for users. The workaround is to deploy with the custom manifest, an XML file that the administrator uploads to the Admin Center as a custom Office add-in. She downloads it from this address and saves it to a secure location:

```
https://pivot.claude.ai/manifest-powerpoint.xml
```

From there she uploads the file under Settings, Integrated apps, using "Upload custom apps". This route is intended for IT administrators deploying to multiple users when the Office Store is disabled.